**Q: Got `max_workflow_runs_error` in my Managed Agents session. Did my run crash partway? I can't find it on any ended event.**

Nothing crashed, because no run was created. In Claude Managed Agents (beta), `max_workflow_runs_error` means the session was at its limit of open workflow runs when the agent tried to start another. An open run is one that has not ended, so the limit concerns runs still outstanding in that session. You won't find this type on `workflow_run.status_ended`: only the `workflow_run.error` event carries it. As with any error that keeps a run from being created, that event's `workflow_run_id` is `null`.